**`VectorDB.load_data(data)` in the Claude Cookbook classification guide**

`load_data` is the Python method that fills the `VectorDB` class in the Claude Cookbook guide "Classification with Claude" (published May 19, 2024). `VectorDB` stores VoyageAI embeddings of training tickets so that similar ones can be shown to Claude as examples. The method makes two checks before it embeds anything. When embeddings and metadata are already in memory, it returns at once. When the pickle file at `self.db_path` (`./data/vector_db.pkl`) exists, it loads that file. Only if both checks fail does it embed the training texts and save the database.

```python
def load_data(self, data):
    if self.embeddings and self.metadata:
        print("Vector database is already loaded. Skipping data loading.")
        return
    if os.path.exists(self.db_path):
        print("Loading vector database from disk.")
        self.load_db()
        return
    texts = [item["text"] for item in data]
    batch_size = 128
    result = [
        self.client.embed(texts[i : i + batch_size], model="voyage-2").embeddings
        for i in range(0, len(texts), batch_size)
    ]
    self.embeddings = [embedding for batch in result for embedding in batch]
    self.metadata = [item for item in data]
    self.save_db()
    print("Vector database loaded and saved.")
```